**If Claude Science auto-review comes back clean, can I trust the result completely? And does it have a cap?**

A clean auto-review isn't a guarantee. Auto-review checks Claude's answer, figures, and files against the code and output behind them, and it has limits:

- It can miss things.
- It doesn't check outside sources.
- It can't always open files on your own compute, meaning your computer or a connected server, lab machine, or cluster.
- It may cover only part of a very long analysis.

There are caps as well. Auto-review runs at most once per message you send, and up to 20 times per chat in 24 hours. Check any result yourself before relying on it.